**Claude Tag breakdowns in usage reports (Anthropic TypeScript SDK 0.124.0)**

Claude Tag category and user breakdowns were added to usage reports in version 0.124.0 of the Anthropic TypeScript SDK, released on 2026-09-04. The version contained a second, separate API feature, which was support for sending a workspace ID on more endpoints than had accepted one through the SDK before.